**Worked Example: A Two-Line RFQ Through Intake**

This hypothetical case shows how the `customer-inquiry-intake` skill in Anthropic's Claude for Manufacturing plugin directs Claude to treat a request for quotation (RFQ) with two line items.

**Sorting the gaps.** For line 1, the email names the material as 4130 while the drawing says 4140. A requirement stated two ways needs a decision, so it enters the ambiguous register with both values, the source of each, and why the difference matters. For line 2, no delivery date appears anywhere. A requirement never stated needs a question to the customer, so it enters the separate missing register, also with its reason.

**Checking manufacturability.** Before anything reaches the customer, Claude compares the request with the plant's materials, processes, size envelope, demonstrated tolerance capability and certifications held. Line 2's drawing shows a 0.002 in true position on the key characteristic labelled KC-2. A tolerance read off the drawing counts as stated, so it is checked against demonstrated capability with its source attached. Had the callout violated that constraint, the report would name it precisely, in the manner of "0.0005 in true position is below this plant's demonstrated capability on this process." A general verdict such as "does not meet plant capability" is ruled out because it is not actionable.

**Recording the recommendation.** Each line receives its own `line_recommendation`. These roll up to an inquiry-level value of `bid`, `no_bid` or `partial`. If the material answer would alter the outcome, the corresponding entry in `would_change_recommendation` identifies line 1 as the line it moves. Claude fills these fields rather than leaving the conclusion only in prose, because the plugin's `quote-build` skill reads them to choose which lines to quote.